Priya maintains a payments service and keeps a sticky note on her monitor: "Every new endpoint needs a matching test file." She wants Claude Code to check this rule automatically. A single question to a model can't settle it, because someone has to open the repository and look.

Claude Code's agent-based hook fits this job. Hooks are handlers that Claude Code runs automatically at specific points in a session. A prompt-based hook makes one LLM call, while a hook with `type: "agent"` has multi-turn tool access. It spawns a subagent that can read files, search code, and inspect the codebase to verify a condition such as Priya's.

Agent hooks are experimental, and their behavior and configuration may change in future releases. For production workflows, command hooks, which run a shell command, are the preferred choice.